**Why Operations Work Suits Agents, and Why Reconciliation Comes First**

Anthropic's guide "The AI Investment Firm" has a chapter on middle-office operations, and it opens with a case for putting AI agents to work there. The guide gives three reasons. The work is high in volume, it is bound by rules, and operations teams already measure it. In the arrangement the guide describes, agents investigate breaks and keep watch over shared inboxes, and the operations team directs what they do.

The usual place to start, according to the guide, is reconciliation: matching records of positions, trades and cash and looking into whatever does not agree. An item that fails to match is called a break.

The guide divides reconciliation between an agent and code. The agent runs on a schedule and gathers the inputs, pulling files from prime brokers, administrators, exchanges and custodians, or pulling on-chain balances. The matching itself is done by code, which lines up the positions, trades and cash.

Once a break appears, the agent takes over again and does three things for each one. It checks how similar breaks were resolved before, it opens a case, and it drafts the follow-up.

The sequence therefore has three stages in Anthropic's description: collection by a scheduled agent, matching by code, and investigation of each break by the agent.